**A pairing session on a Managed Agents research agent**

Two engineers sat down to reduce the spend of a research agent built on Claude Managed Agents.

**Ines:** We have a credential for the Usage and Cost Analytics API, and I pulled token totals by model. Is there any reason to open the code?

**Tomas:** Yes. Reading the request-building code is the fallback when a team has no credential or its traffic is on a cloud platform the reports don't cover. We have the reports, and we still need the code, since they can't show structure.

**Ines:** Structure such as what?

**Tomas:** The loop, for one. I want to know how many turns deep it goes, and whether large tool results accumulate from turn to turn. A total of input tokens tells us neither.

**Ines:** The agent also starts dynamic workflow runs. I assumed those were just orchestration.

**Tomas:** They carry cost. The agent writes a workflow, that workflow starts the run's agents, and those agents spend tokens.

**Ines:** Then I'll trim the agent's configuration first and see what drops.

**Tomas:** Reverse the order. The workflow should be read before we change either the agent or our application code, because it determines which agents get started.

**Ines:** Is reading it free, like the usage reports?

**Tomas:** No. The report reads consume no tokens, but reading the workflow the agent wrote is a paid model call. We get approval for that spend before doing it.

Their notes ended with three items: loop depth and accumulated results, an approval request for reading the workflow, and no edits until that reading was done.